Refusing secrets from your organization's settings is an option on a Claude Tag self-hosted Agent Proxy, which accepts those secrets by default. Once it is set, Anthropic refuses requests through that proxy that need any of these:

- saved secrets
- header values set in a rule
- tokens for an OAuth sign-in
- tokens made from a saved private key or service account key

Credentials that use a secret reference to the proxy's secrets file still work. The proxy also still gets the Anthropic API tokens it keeps for runners and sessions.